**Large jobs and small jobs in Claude Code**

Auditing a whole codebase, carrying out a large migration, or drafting a plan from several angles can exceed what a handful of workers handles, and the results may need cross-checking before they reach you. Claude Code's feature for such jobs is the dynamic workflow, a Claude-written script running many subagents, which begins when your prompt asks for a workflow. Checking one claim, reviewing one file, or researching one question needs only a subagent, an isolated worker that returns a summary.